**We manage several projects in UpHome Admin and I've used a fair number of Claude plugins. My understanding is that the health report command in UpHome Control covers a single project at a time. Correct?**

Correct. The command is `/project-health`, and the Claude marketplace listing for UpHome Control describes it as a "Weekly health report for one UpHome project". Its stated scope is one project, and the report is a weekly one. The command ships in the plugin together with the Uphome Control connector, which connects to `ai.up.homes`, and the `control` skill. The plugin is read-only and is offered to UpHome customers in the European Union.